The baseline re-grade in `/claude-api hillclimb` involves the judge alone. It applies when the rubric or the ground truth (the expected value for a case) in an eval of a Claude-powered app turns out to be wrong. The developer corrects the fault, then runs the judge again over the transcripts that the baseline run saved. The model under test is not called a second time. This happens in place and before round 1, so the loop of edits and re-scoring starts from corrected grades.